Custom video sessions and embedded Zoom meetings are handled by different commands in Claude's Zoom plugin. For custom video-session implementation details, the plugin routes through `/build-zoom-video-sdk-app`. For embedded Zoom meeting implementation details, it routes through `/build-zoom-meeting-sdk-app`. A developer who instead needs Zoom REST endpoints, scopes and resource patterns uses a third slash workflow, `/build-zoom-rest-api-app`.